**An API key also authenticates session requests**

An API key is one of the credentials that the Claude API accepts for Claude Managed Agents (beta) session requests, including a request that creates a session with file references in `metadata`. An access token from Workload Identity Federation, obtained by exchanging a workload's identity token, is another. Federation is therefore one route to an authenticated session request, and the API accepts other credentials besides it.